A calendar reminder pops up at nine each Monday for the tech lead of a real-estate listings site in Portland, telling her to start the agent that summarizes search-ranking news. When she is on vacation, no digest appears.

Claude Managed Agents can take over the timing through the `schedule` block of a deployment, the YAML file that defines when and how an agent runs. The Field monitor quickstart already uses her slot:

```yaml
schedule:
  type: cron
  expression: "0 9 * * 1"
  timezone: America/Los_Angeles
```

The `type` is `cron`. The `expression` has five fields, and this one reads as minute 0, hour 9, any day of the month, any month, weekday 1, which is Monday. The `timezone` key makes that 9:00 Pacific time. She copies the three keys into her deployment and deletes the reminder.